Take a customer who has a direct agreement with a platform and who also passes the eligibility criteria that Anthropic approved in writing for that platform. With both in place, the platform has no need to consult Anthropic's eligibility list for Enterprise Frontier Safeguards (EFS). It can mark the customer as eligible right away. That mark then substitutes for Anthropic's own verification of the customer. If only one of the two conditions holds, this route around the list isn't available.